# Two draft escalations for Compliance API 503s, with edits

Both drafts are addressed to an Anthropic representative, and both need changes before sending.

## Draft 1: a project delete

> "Our delete failed with a 503 that says nothing was deleted, so the project is untouched. Please help."

Name the error precisely. The call was `DELETE /v1/compliance/apps/projects/{project_id}` on a project in the new projects experience. It returned type `overloaded_error`, the code `deletion_not_run` in `error.details.error_code`, and the message "The delete was not run, and nothing was deleted." The file delete, `DELETE /v1/compliance/apps/chats/files/{claude_file_id}`, returns that code too when it cannot run on one of such a project's files, so state which endpoint was called.

Remove "untouched". The message covers only this request, and an earlier one might have deleted some of the project's sessions or the entire project. Check whether the project is already gone. If the content still needs deleting, send the note with the `request-id` response header.

## Draft 2: a transcript export

> "Local session transcripts for one organization returned 'Captured content is temporarily unavailable' on three nightly runs."

Local sessions run on users' machines, and their endpoints have four 503 conditions: index unavailable, captured content unavailable, retention overrides not evaluated, and tags unreadable. Any of them recurring across runs justifies contacting the representative, again with `request-id`.

One exception applies here. If this organization uses a customer-managed encryption key, escalate only when the error continues while that key is usable, so confirm the key's status first and state it in the note. If the failure looks service-wide, check status.anthropic.com.